**I'm moving from Johannesburg to Lusaka. Someone said South Africa is the only country down here with Claude, so will I lose it?**

That claim is wrong, and both ends of your move are covered: South Africa and Zambia are each locations where Claude can be accessed. Ten Southern African countries are supported in all. Besides those two, they are Angola, Botswana, Eswatini, Lesotho, Malawi, Mozambique, Namibia and Zimbabwe. Visits to Gaborone, Windhoek, Harare or Maputo would also keep you inside supported locations. The Claude Help Center article "Where can I access Claude?" names each of these ten countries.